**A job that vanishes after lunch**

Tomás runs a remote data-export service for his analytics team. A teammate starts an export from Claude Code, quits, and resumes the session later. The server then can't find the job, because Tomás stores running jobs in a table tied to the connection that created them.

His server uses the tasks extension of the Model Context Protocol (MCP), in which a long `tools/call` is answered with a task identified by a `taskId`. That ID has to stay answerable across connections. After a session resume, Claude Code asks about the task on a new connection, not the original one.

The fix is to look up tasks by `taskId` in a store that outlives any single connection. Claude gets the result after a resume only if the server still knows the task, so Tomás should keep finished results for at least an hour.